When someone asks "can we fire this person", says "term review" or "reviewing a termination", or simply lays out a dismissal scenario, Anthropic's Employment Counsel plugin (employment-legal, in the GitHub repository anthropics/claude-for-legal) has a skill intended for that request. The user describes the termination or attaches documentation, and the review addresses high-risk flags, severance together with a release, and when final pay is due in the relevant jurisdiction. That skill is named termination-review, and it is invoked with this command:

```
/termination-review
```